# How Code session retention works in Claude Desktop on 3P

Claude Desktop on 3P (the app running in third-party mode) can clear out old Code sessions on a schedule that an administrator chooses. The managed-configuration key is `codeSessionRetentionDays`, shown in the app as "Code retention period". It has existed since version 1.52386.0, takes an integer from 1 to 3,650, and applies only in third-party mode. The number counts idle days: a Code session and its conversation are deleted after that many days without use, and opening a session counts as use. If the key is unset, or its value cannot be read, the app deletes nothing.

Deletion can begin soon after the app receives the period, so sessions that are already old may go quickly. Pinning a session does not protect it. Uncommitted work in a folder that the user chose is kept, but an unchanged worktree is removed together with its Git-ignored files.

Several things survive the cleanup. Examples include:

- sessions that are running or on screen
- sessions under another computer login or another organization ID
- prompt history and shell snapshots
- SSH and WSL sessions, unless the separate key `codeSessionRetentionIncludeSshAndWsl` adds them

A second setting can remove conversations earlier. Claude Code has its own `cleanupPeriodDays`. When it appears in Claude Code's managed settings, or is set under 2 in a user's own settings, it can delete conversations sooner than the Claude Desktop period. That holds even when `codeSessionRetentionDays` is unset, so leaving the Desktop key blank does not guarantee that every conversation stays.